# stdio and Streamable HTTP Compared: Testing and Notifying in MCP TypeScript SDK v2

A server built with v2 of the MCP (Model Context Protocol) TypeScript SDK can be served over stdio, for local tools that a host launches as a subprocess, or over Streamable HTTP, for remote services and multiple clients. According to the Node/TypeScript SDK v2 guide in Anthropic's mcp-builder skill, the choice affects how a self-check client connects, and serving behind the HTTP handler changes how notifications are published.

| | stdio | Streamable HTTP |
|---|---|---|
| Starting the server for a test | The transport launches it with `command: "node"` and `args: ["dist/index.js"]` | Start it first with `TRANSPORT=http npm start` |
| Client transport | `StdioClientTransport` | `StreamableHTTPClientTransport` |
| Transport's package | `@modelcontextprotocol/client/stdio`, which also exports `getDefaultEnvironment` | `@modelcontextprotocol/client` |

For stdio, the test creates `new Client({ name, version })`, with `Client` imported from `@modelcontextprotocol/client`, and connects with `await client.connect(new StdioClientTransport({ command: "node", args: ["dist/index.js"], env }))`. For HTTP, this transport takes the place of the stdio one:

```typescript
new StreamableHTTPClientTransport(new URL("http://127.0.0.1:3000/mcp"))
```

Notifications work differently behind `createMcpHandler`, the function that returns the HTTP handler. Every request there is served by its own server instance, so changes go out through `handler.notify.toolsChanged()` and `handler.notify.resourcesChanged()` in place of the handles that registration calls return. The guide says to notify only when the server's capabilities actually change.

Several runnable examples in the modelcontextprotocol/typescript-sdk repository cover HTTP deployments. Serving on Hono or another web-standard runtime appears in `hono` and `bearer-auth-web`. Sessionful 2025-era HTTP deployments appear in `standalone-get` and `sse-polling`. The `todos-server` example is a single reference server that shows every server feature.